**I'm new to Claude in Slack. It told me it couldn't open a link, then summarized that very article after a web search. How can it know what's on a page it can't open?**

Searching and opening a page take different paths in Claude Tag. Web search runs on Anthropic's servers and needs no setup, and each search brings back content from the pages it matches. Claude can often answer from that returned content alone, which is what happened with your article. Opening the link directly is a separate action. It happens from the channel's sandbox, the isolated workspace where Claude runs, and that can be blocked for a given website even while a search finds the same page.